**What a TypeScript developer needs to build a chatbot for MCP servers**

A developer who wants a chatbot, driven by a large language model, that talks to Model Context Protocol (MCP) servers from TypeScript should check four things first. The computer can be a Mac, a Windows PC or a Linux machine. Node.js has to be version 24 or newer. `npm` should be on its latest release. The TypeScript MCP SDK must be 2.0.0 or later. Those are the prerequisites of the TypeScript track of the "Build an MCP client" tutorial in the 2026-07-28 MCP docs.